**I kicked off a Managed Agents session without a budget and now I'm nervous. I assumed I could just update it to add one, but I got a 400. Bug?**

That's the intended behavior. In Claude Managed Agents (beta), a budget, meaning the hard spend cap for a session, can be attached only at the moment the session is created. Trying to add one to an existing session that has none returns a 400 error.

Sessions that were created with a budget are more flexible. You can change their cap or remove it at any time, and if the budget had paused work, either update resumes that work. So when you expect to want a cap, include `budget` in the create call and adjust the figure later.